**Q: When a new version of the MCP protocol comes out, all the official SDKs get it at the same time, right?**

No. The official Model Context Protocol (MCP) SDKs adopt new protocol revisions on their own schedules, so support for a revision in one language doesn't tell you whether another language has it yet. Check each SDK's documentation for the revisions it supports. If you write a server in Go and a client in TypeScript, for example, look up the supported revisions at go.sdk.modelcontextprotocol.io and at ts.sdk.modelcontextprotocol.io separately. The same advice applies to all ten official SDKs, including those in Tier 1 of MCP's tier classification.